# Fallback strategies in enterprise search

A search that spans several tools can fail in part. One tool may be down while others respond, or a tool may respond with nothing useful. The search-strategy skill of the enterprise-search plugin, published in the GitHub repository anthropics/knowledge-work-plugins, gives Claude instructions for these situations. In this skill, a "source" is one connected tool that gets searched, such as chat, email, a wiki or a project tracker. The skill names four fallback cases: a source is unavailable, a source returns no results, all sources return nothing, and a source is rate limited.

The first case is an unavailable source. Claude is told to skip it, carry on with the remaining sources and note the gap.

The second case is a source that answers with an empty result. Here the skill directs Claude to change the query: use broader terms, remove date filters and try alternate keywords.

The third case arises when every source comes back empty. At that point the instruction is to suggest query modifications to the user.

The fourth case is rate limiting. Claude is to note the limitation, return results from the other sources and suggest retrying later.

Two of the four cases, unavailability and rate limiting, concern access to a tool, and both responses combine results from the sources that still work with a note about what is missing. Only the rate-limited case adds a suggestion to retry later. The other two cases concern empty results, and they differ in who adjusts the query: Claude does so for one empty source, while the user receives suggestions when all sources are empty.